**Design note: handling upgraded projects in a chargeback pipeline**

This pipeline bills teams by the project tag `cost_code`, using the beta tag reports in the Claude Usage and Cost Analytics API (header `analytics-usage-cost-2026-08-24`). It groups with `group_by[]=tags.claude_project[cost_code]` and also stores totals by `claude_project_id`.

**Two IDs for one project.** When a classic project (one that bundles chats) is upgraded, a project with its own `chan_` ID is created, while the `claude_proj_` ID stays with the classic project. Reports can list usage under either ID, so the pipeline maps both to one internal record.

**Tags after an upgrade.** An upgrade may or may not copy the classic project's tags, and the report differs in each case.

- When tags were copied, usage from both IDs falls under the same `cost_code` value. That lasts until someone changes a tag on one of the two IDs.
- When tags weren't copied, the `chan_` ID's usage has no tag value for the period before a tag is set on that ID. An empty filter entry finds usage without a value: `tags[claude_project][cost_code][]=`.

**Keys and names.** The company has a parent organization with several children. Its parent key reports across them, but tags belong to each organization, so grouping or filtering by project tag with that key returns `400`. The parent key also can't call Get Chat Project Usage or Get Project Usage. The pipeline therefore holds one Analytics API key per child organization and uses it for both the tag report and the project names.